**Q: Each step of my agent needs a small hint that stops mattering once the step ends. Right now the hints accumulate and I pay for all of them on every call. Does the Claude Messages API have something disposable?**

Yes: turn-scoped system messages, currently in beta. You append a message with `role: "system"` and `clear_at: "next_user_message"` at the step where the hint applies. The model receives its text for that one turn. Afterward the message stays in your conversation history but consumes no tokens, so old hints stop adding to your input. Requests need the `mid-conversation-system-clear-at-2026-08-21` beta header.

```json
{
  "role": "system",
  "clear_at": "next_user_message",
  "content": "The build step just timed out after 60 seconds."
}
```